**I only need a quick role that adds one capability in Claude Enterprise. Fine to set that on the Capabilities tab and skip the other tabs?**

Don't skip them. New custom roles come with permissive default settings, so a tab you never opened can still grant something you didn't mean to give. Connectors are one example: a new role starts at "Needs approval" on every connector, which leaves the tools available to its members.

Whenever you create a role or modify an existing one under Organization settings > Roles, confirm the settings on each of its tabs (Capabilities, Permissions, Connectors and Models) before clicking "Save." That review is how you avoid granting unintended permissions.